**Giving each local project thread its own git worktree from the terminal**

When threads from a Claude Code project run on your computer, two of them working in one folder at once can overwrite each other's changes. If that folder is a git repository and you connect it from a terminal, every thread can get a separate worktree. On Claude Code v2.1.302 or later, start this in the folder and keep it running:

```bash
claude remote-control --spawn worktree
```

Without `--spawn worktree`, `claude remote-control` still connects the folder, and threads use the folder directly. Projects are in public beta.